With Docker Compose, the host is what you size for heavy dynamic workflow use on self-hosted Claude Managed Agents. Dynamic workflows (beta) let an agent write a script that starts many agents, and each server runs up to 128 of them at once with the default `scheduler.max_concurrent_turns`. If runs often approach that number, choose a host that gives each server 4 vCPUs and 8 GiB of memory, and add 1 GiB if you use the Files API.